The 2026 State of AI Agents Report, published on claude.com, asked survey respondents what types of agents their organization intended to build in the next 12 months. Research and reporting came first, chosen by 56% of respondents overall. Interest was stronger at larger organizations: 58% of enterprises and 57% of mid-market companies planned such agents, compared with 44% of startups and small and medium-sized businesses (SMBs).